**Piloting EFS in one workspace out of five**

*Pilot plan: Enterprise Frontier Safeguards (EFS) in one of five customer-traffic workspaces. What happens with Access Transparency in the other four, and can we undo it in the pilot?*

The other four get no records, unless Access Transparency is already on for your whole organization. Access Transparency, the Compliance API record of Anthropic personnel's access to your data, turns on one workspace at a time in the organization that carries your EFS customers' traffic, and it covers only that workspace.

You can't undo it afterward. Turning on EFS in the pilot workspace turns on Access Transparency there permanently. The same holds on Claude Platform, Claude Platform on AWS, and Claude Models on Google Cloud (Anthropic managed).